The `authorization_check_unavailable` code distinguishes one 503 error from another on Admin API requests for External Storage (customer-owned storage, Enterprise Frontier Safeguards beta). Attach, register, and activate can return it when Anthropic's approval couldn't be checked; wait the seconds in the `Retry-After` header, then send the same request. A 503 with no `error.details.error_code` means something else: Anthropic couldn't run its bucket check. That one comes from activate, and from attach on Amazon S3. Try again in a few minutes, and tell your Anthropic account team if it continues.